**I'm drafting the on-call runbook for our MCP tunnel. Which security chores need an owner on our team?**

Four operational items belong in it, all assigned to your organization for an MCP tunnel on Claude Platform (research preview). First, manage the server certificate and renew it ahead of its expiry. Second, configure OAuth on each MCP server you expose through the tunnel. Third, restrict network access for the proxy, which is the routing component running in your network, and for the MCP servers themselves. Fourth, notify Anthropic if you suspect a breach. Securing the tunnel tokens and TLS private keys is also your job, so give that an owner too.